**Our threat review covered page text and screenshots. Can the address bar itself be an attack path?**

Yes, add it to the review. When your application reports tabs to Claude's browser use tool (`browser_toolset_20260801`) through a `browser_state` block, the API turns each entry into text for Claude, and it renders the tab's `url` verbatim. The URL comes from the page, so a hostile site can place wording in it that is meant to steer Claude. That makes it a prompt-injection surface.

The fix belongs in your executor: sanitize page-supplied URLs before you write them into `tabs`. Titles are handled differently, since the API escapes their double quotes and backslashes, but tab URLs get no such treatment. The API's length and character limits are only a minimum and don't replace your own sanitizing.